What does a stored Slack login have to look like so that a warehouse's restocking agent can message the floor staff? The developer holds a token and its expiry time, and has no idea how to label them.

Claude Managed Agents keeps MCP server credentials in a vault (an MCP server is a tool server the agent connects to). For OAuth, the credential's `auth` hash has five parts. `type` is `"mcp_oauth"`. `mcp_server_url` names the server the token is for. `access_token` is the token, `expires_at` is a timestamp, and `refresh` is a nested hash of renewal details. In Ruby:

```ruby
auth = {
  type: "mcp_oauth",
  mcp_server_url: "https://mcp.slack.com/mcp",
  access_token: "xoxp-...",
  expires_at: "2026-04-15T00:00:00Z",
  refresh: {
    token_endpoint: "https://slack.com/api/oauth.v2.access",
    client_id: "1234567890.0987654321",
    scope: "channels:read chat:write",
    refresh_token: "xoxe-1-...",
    token_endpoint_auth: {type: "client_secret_post", client_secret: "abc123..."}
  }
}

client.beta.vaults.credentials.create(vault.id, display_name: "Alice's Slack", auth: auth)
```

The call sits in the SDK's beta namespace.